For an internal tech talk, a developer at a podcast-hosting company is building a slide that summarizes the Claude features behind their show-notes generator. One column covers availability and another covers data handling, and the row for Claude's self-directed reasoning is still blank.

That feature is adaptive thinking, in which Claude determines for each request whether to think and how much. The row reads as follows:

- **Availability:** select models only, among them Claude Opus 5.6, Claude Sonnet 5.6 and Claude Haiku 5.5, with the list varying by platform.
- **Zero data retention:** eligible, with restrictions that apply to Covered Models.
- **HIPAA readiness:** eligible.
- **Applicable endpoint:** `/v1/messages`.

The zero data retention entry needs its qualifier on the slide, because writing only "eligible" would drop the restrictions on Covered Models.